A list of example products can look like a recommendation, so the Claude for Manufacturing plugin avoids offering one when it asks what software a plant runs. The person types what they actually use, and whatever they name, including nothing, is taken as valid. Four open questions cover documents and email, maintenance, design or CAD, and orders and invoicing. This is the Systems step, group 1 of the `onboarding` skill's interview.